To check and improve a 3D model that Claude has generated, a user can preview it inside Claude or open it in SketchUp for evaluation, iteration or manual changes. Refinement can continue across model versions, using Claude and SketchUp together, for as long as the user wishes. These review options belong to the SketchUp connector for Claude, found under Trimble SketchUp in the Claude marketplace.